**When did an MCP session start and stop?**

As of March 2026, the Model Context Protocol (MCP) specification had no rule for the start or end of a session. Each host application decided for itself, so session boundaries differed greatly among deployed clients, and lining a session up with one conversation was uncommon. That gap is documented in SEP-2567, created 2026-03-11, which counts the undefined lifetime among its reasons for replacing sessions with explicit state handles, meaning server-minted identifiers that the model passes into later tool calls.